After testing a colleague's notebook, a QA engineer has four kinds of feedback: readers will wonder what happens underneath, they will not know which jobs the technique suits, it fails on some inputs, and two errors came up repeatedly during setup. She wants to suggest where each note should go in the draft for Anthropic's claude-cookbooks repository.

The repository's cookbook-audit skill, a rubric for reviewing Cookbook notebooks, has an optional section for each. How It Works gives a brief explanation of the underlying mechanism. When to Use This covers appropriate use cases and contexts. Limitations & Considerations holds caveats, failure modes and constraints, so the failing inputs go there. Troubleshooting lists common issues and solutions, which fits the recurring setup errors. How It Works stays brief, in line with the skill's view that cookbooks are not comprehensive explanations.